**What does the CLAUDE_SDK_MCP_TOOL_SCHEMA_UNCONVERTIBLE warning say? I want to find it in my logs.**

That code belongs to a Node.js process warning from the TypeScript Claude Agent SDK. It appears when a server made with `createSdkMcpServer()` omits a tool whose input schema can't be converted to JSON Schema. The warning begins with this text, where the placeholders stand for the tool and server names:

```text
Tool "<name>" on SDK MCP server "<server>" was left out of the server's tool list, because its input schema cannot be converted to JSON Schema
```

After that opening, the warning includes the conversion error's message when the error has one. It ends by saying what to check and change, so read it through before editing the schema.